**The ZipRecruiter Plugin for Claude**

ZipRecruiter appears as a plugin in the Claude marketplace on claude.com. Its listing describes it in two sentences: "Search ZipRecruiter jobs and apply without leaving Claude. Find remote, part time and full time jobs near you." The plugin therefore covers two stages of a job hunt, finding openings on ZipRecruiter and applying for them, and it places both inside the conversation with Claude.

A search starts from one of two things, a job title or a location. The location can be the user's own area, since the plugin looks for jobs near the user. Once there are results, the user can narrow them along five lines:

- salary
- distance
- remote or work from home
- part time or full time
- date posted

The starting points and the filters do different work. A title or location defines the initial set of jobs, and the filters reduce that set to the openings that fit the user's pay, travel, schedule and recency preferences. Someone might begin with a job title, keep only the full time postings, and then narrow further by date posted.

Under the heading "Tools", the marketplace listing for the ZipRecruiter plugin has a single entry, `search_jobs`. No other tool is named there, although the description covers applying as well as searching.